While a developer is signed in to the organization, Claude Code keeps the computer's default permission mode and applies the computer's restrictions and allow rules alongside the Enterprise Admin Console settings. The connection works differently: the one from the console takes the place of the computer's. Certain local settings also lose their effect and belong in the console instead. An administrator should review these changes first when keeping managed settings beside the console, before adding the organization's ID as `forceLoginOrgUUID`.